**Q: When does StockPilot contact the purchasing lead?**

The notify-templates skill in the StockPilot workshop (anthropics/cwc-workshops) lists three triggers in its routing table. One is a single purchase order over $25k. Another is a deviation from the scored supplier. The third is consideration of a new supplier. In each case the message reaches the purchasing lead by direct message or email, not through the channel. Since this goes beyond the default `ops` channel, which carries routine traffic such as low-stock alerts and weekly reports, the skill also has Claude add one line saying which threshold was crossed.